A model id, a token limit and the user's text make up a basic Claude API request from Java. The Anthropic Java SDK collects them with `.model(...)`, `.maxTokens(...)` and `.addUserMessage(...)` on a builder, and the client's `messages().create(...)` call returns the reply as a `Message`. The object being built is `MessageCreateParams`, imported from `com.anthropic.models.messages`. A beta class with the same name exists for `client.beta().messages()`, so the import matters.

```java
import com.anthropic.models.messages.Message;
import com.anthropic.models.messages.MessageCreateParams;

MessageCreateParams params = MessageCreateParams.builder()
    .model("claude-opus-5-6")
    .maxTokens(16000L)
    .addUserMessage("Which river flows through Vienna?")
    .build();

Message response = client.messages().create(params);
```